Check where your application runs before you create a user profile for Enterprise Frontier Safeguards (EFS). On Claude Platform, an application may be able to use one profile for everything, if you answer No to the question about end users and hold the key and bucket. On a cloud platform the first move is different: talk to your account team ahead of creating any profiles at all. That instruction includes Claude Platform on AWS, despite the similar name.